# Questions and answers: writing the code behind a Claude Code plugin hook

**What is a hook, and must it be a shell script?**
A hook makes Claude Code do something automatically at a lifecycle point, such as after a file edit. A shell command is one choice. The others are an HTTP request, an MCP tool call, a prompt to a model, and a subagent.

**How does a plugin call a script that it ships?**
It refers to the script through `${CLAUDE_PLUGIN_ROOT}` in `hooks/hooks.json`. This hook runs after each `Write` or `Edit`, provided that `scripts/format.sh` exists in the plugin and is executable:

```json
{"hooks": {"PostToolUse": [{"matcher": "Write|Edit", "hooks": [
  {"type": "command", "command": "\"${CLAUDE_PLUGIN_ROOT}/scripts/format.sh\""}
]}]}}
```

**Why is the path wrapped in escaped quotes?**
Without `args`, the `command` string goes through a shell. Double quotes keep the path as a single shell word after the variable expands.

**When can the quotes be left off?**
They are unnecessary when you pass `args`. No shell runs in that form, and every element is delivered as exactly one argument.

**What can the script read from its environment?**
Each hook process has `CLAUDE_PLUGIN_ROOT` and `CLAUDE_PLUGIN_DATA` set. For every user configuration value, which is a setting that Claude Code prompts the plugin's user for, there is also a variable named `CLAUDE_PLUGIN_OPTION_<KEY>`.

**Can a hook be JavaScript that runs within Claude Code itself?**
Yes. Add a `modules` key to the same `hooks/hooks.json` and list a module file there. Its functions run inside Claude Code and are able to draw in the interface. The term for a plugin with such a module is a mod.